**Troubleshooting: thinking blocks become invalid after the client trims history**

*Symptom.* An agent built on the Claude API shrinks bulky tool results to one-line extracts whenever a phase of work ends. The thinking blocks that follow the trimmed turns are no longer valid.

*Cause.* This technique, client-side pruning, rewrites earlier turns. Claude models that run the preserved-thinking check compare the conversation as it was sent, and a rewritten turn invalidates every thinking block after it. No workaround lets the prune and the later thinking both survive. Anthropic's Preserved thinking page says which models run the check.

*Fix on models that run the check.*

- Decide the size of tool results and images before the first request that carries them.
- To remove content later, use the server-side edits: context editing, which clears old tool uses or thinking, or compaction, which summarizes and continues. Neither changes what the client sent, so neither counts as an edit.
- If the reduction has to happen in the client, two options remain valid. The client can compact to a single summary message that replays nothing from earlier, or it can prune and then drop every later thinking block, accepting that this reasoning is lost.

*On models without the check.* Pruning at natural phase boundaries still works. Keep the message array byte-identical from one prune to the next, so each prune causes a single cold cache miss. An array that shifts every turn misses every turn.

*A related cause.* Editing `system` or `tools` during a conversation also leaves invalid thinking blocks on models that run the check, and it restarts the prompt cache. Roll such edits out to new conversations only where possible.